When the Zoom API returns not found for something that plainly exists in the Zoom UI, the identifier in the request is a leading suspect. It may be the wrong kind, such as a numeric Meeting ID where a Meeting UUID is expected or the reverse, or it may be URL-encoded incorrectly. The Zoom plugin's "REST API 5-Minute Preflight Runbook", in Anthropic's knowledge-work-plugins GitHub repository, names this ID type or encoding mismatch as a top cause of the symptom.